`evaluated_permission: "allow"` at the top level of a Claude Managed Agents tool-use event has two possible origins, and the event's `evaluation` object tells them apart.

```json
{"type": "always_allow"}
{"type": "auto", "evaluated_permission": {"type": "allow"}}
```

The first form means the resolved permission policy is `always_allow`. The second means the server evaluated the call under the `auto` policy and determined it safe. Either way the call ran, with one exception: on `agent.custom_tool_use`, the event for a tool your application handles, `"allow"` means the call is yours to run and does not say that it ran.